**Where to look when the connection never appears**

The sign-in page loaded, the password was accepted, and access was approved, yet the connector in claude.ai doesn't show as connected. The developer facing this runs a newsroom's photo-archive MCP server, which Claude Enterprise reaches through an MCP tunnel. Her first impulse is to have the connector removed and added again with different values until something works.

A working OAuth sign-in through the tunnel ends with the connector showing as connected, so this result means the verification failed. The next step is to find the symptom she observed in the sign-in troubleshooting entries of the Claude Enterprise MCP tunnels documentation.

Guessing has a cost. If the connector uses **Tunnel OAuth configuration**, the setting that holds the OAuth URLs, its values can't be changed after an Owner adds it. Correcting one means removing the connector and adding it again, and each member then has to connect again.